Volunteers at a seed library type free-form notes about donated packets, and Claude turns each note into a record with variety, year and quantity. The developer wonders whether the API gives any signal when a record comes back in the wrong shape.

The Claude Messages API has a stop reason for this: `schema_enforcement_failed`. It applies to requests that use structured outputs or strict tool use, where you supply a schema for the output. In rare cases the response might not match that schema, and on models later than Claude 5.5 this `stop_reason` value can tell you when.

It arrives in a successful response, so check the field before saving a record. In Python:

```python
if response.stop_reason == "schema_enforcement_failed":
    print("Output didn't match the schema; discarding this response")
```

Discard such a response, and don't run any tool calls it contains.